# Questions and answers: what changes when Claude Code's Code Mode is on

Code Mode is a Claude Code feature in which Claude writes a piece of JavaScript that makes several tool calls, instead of requesting each call directly.

**Is Code Mode a stable feature?**
No. It is experimental and off by default, and any release may change or remove it. Feedback goes through the `/feedback` command.

**What does auto mode examine?**
Auto mode's classifier reviews the JavaScript code, not each tool call that the code makes.

**What happens when a `PreToolUse` hook has a problem?**
A `PreToolUse` hook runs ahead of a tool call, and the default outcome depends on the kind of problem. A hook that doesn't finish leads to a refused tool call. A hook that fails another way leaves a call that can still run.

**Can I use Remote Control or Claude in Chrome?**
Neither is available in a Code Mode session. Computer use and MCP events are unavailable too.

**Can connectors send files?**
File transfers can't be used to send files while Code Mode is on.

**Can I carry the session over to the Desktop app?**
No, a Code Mode session can't be moved there.

**Can I put the session in the background, or fork it there?**
You can't turn it into a background session, and `/fork` can't start a background copy. If the plan for a task includes either step, start the session with the ordinary tools.